# Refactoring diary: moving a weekly model report off `usage_report/messages`

**Starting point.** Our Claude Console organization had a script calling the legacy Usage and Cost API:

```
/v1/organizations/usage_report/messages?starting_at=2026-09-01T00:00:00Z&ending_at=2026-09-08T00:00:00Z&group_by[]=model&bucket_width=1d
```

**Step 1: listing what stays.** I kept the credential, the `anthropic-version` header, the names `starting_at` and `ending_at`, the `[]` array suffix, and the pagination, token and cost field names. The widths `1m`, `1h` and `1d` also survive on the usage endpoint.

**Step 2: the header.** The legacy pair (this endpoint and `/v1/organizations/cost_report`, neither available to Claude Enterprise organizations) needs no beta header. The Usage and Cost Analytics API is in beta and wants `anthropic-beta: analytics-usage-cost-2026-08-24` on each request. The Python SDK sends it for me.

**Step 3: renames.** `bucket_width` became `time_bucket_width`. In neighboring scripts, `context_window[]` became `context_windows[]`, and `account_ids[]` and `service_account_ids[]` merged into `actor_ids[]` with the same tagged IDs. Grouping by `account_id` or `service_account_id` became grouping by `actor` or `actor_type`, with values in `actor.user_id` or `actor.service_account_id`.

**Step 4: a mistake.** I first dropped the bucket parameter, expecting the old `1d` default, and got one total per model for the week. `time_bucket_width` has no default. Setting it requires `ending_at`, and `1m` would cap the request at 24 hours.

**Result.**

```python
import anthropic

client = anthropic.Anthropic()

rows = client.beta.organization.analytics.usage.list(
    starting_at="2026-09-01T00:00:00Z",
    ending_at="2026-09-08T00:00:00Z",
    time_bucket_width="1d",
    group_by=["model"],
    limit=1000,
)

for row in rows:
    print(f"{row.starting_at} {row.group.model}: {row.usage.total_tokens}")
```